**`pause_after_compaction` and `instructions`**

`pause_after_compaction` and custom `instructions` are options of server-side compaction, the Claude API feature that summarizes a conversation inside the API. They complement the trigger threshold of the `compact_20260112` edit, which is placed in `context_management` and used with the `compact-2026-01-12` beta. The threshold has a floor of 50,000 tokens.